Every morning Theo, the development assistant at a youth orchestra, opens envelopes holding paper checks from supporters. He also fixes mistakes in gifts already on file and answers questions about whether a particular gift arrived.

The Chariot plugin for Claude covers each of these jobs, on the condition that a Chariot account is connected first. Once it is, a user can look up donations, create them and reconcile them. The plugin also lets the user process checks received by mail and edit donation details. For Theo, the morning's envelopes fall under check processing, a wrong entry falls under editing, and a question about a gift falls under lookup. He would do all of it from a Claude conversation after connecting the orchestra's Chariot account.